# Questions and Answers: Starting and Closing a Project with Claude

These answers follow Claude Academy's course "AI Fluency: Framework Foundations" and its Description-Discernment loop, a repeated cycle of telling Claude what you need and judging what it returns.

**Should I begin with the first task right away?**
The course advises preparation first. Open a conversation with Claude, explain the project, and discuss how you will handle Description, the skill of communicating your needs.

**What do we discuss in that conversation?**
You cover three groups of questions, on Product Description, Process Description and Performance Description. Going through them with Claude establishes clear expectations for the work ahead.

**What if I care less about format than about how Claude works with me?**
That concern belongs to Performance Description, which sets the collaborative behavior you want during the project. You might ask for brevity or for detail, for challenge or for support, for attention to ideas or to analysis.

**Once Claude's output looks good, is the task done?**
One step remains, called Integrate. You add your unique perspective, creativity or knowledge of the domain, and you decide finally what stays, what changes and what goes. Responsibility for the final output is yours.

**What should I think about when the project ends?**
The course suggests three lines of reflection. Look for patterns in the kinds of description that produced the best outcomes. Consider whether describing or discerning demanded more effort from you, and why. Then set the actual execution beside your initial plan and note the adjustments you made on the way.